**Do I need an empty state for `controls`?**

*Building a small viewer for Compliance API Security posture responses. What comes back outside the list of controls, and should I plan for that list being empty?*

The `controls` array is never empty, so a successful response always has control objects to show. Four other fields sit beside it at the top level:

- `type` is always `security_posture`.
- `organization_id` is the organization's UUID.
- `evaluated_at` is the time at which every control was evaluated, in RFC 3339 format and UTC.
- `comments_status` says whether attestation comments were read, with a value such as `not_enabled`.

Since `evaluated_at` applies to all the controls in the response, your viewer can display it once as a heading, for example `2027-02-09T09:00:02.417305Z`.